**How soon can Claude Cowork be hooked up to our systems for real work?**

On the first day, according to Anthropic. Its guide "Deploying Claude across your organization" puts it this way: "Connecting the systems to get real work done is possible on day one." The claim covers the connection step, which is the opening stage of the adoption arc that the guide describes for Claude Cowork. After Claude is connected to real work, the arc continues with getting one deliverable back, encoding what worked as a skill, and then bundling and sharing it. The day-one statement is attached to connecting the systems, and not to those later stages.